**`thinking: {"type": "disabled"}` on the Claude API**

This setting turns off thinking, the reasoning a Claude model writes before and between its answers and tool calls.

```
thinking: {"type": "disabled"}
```

Of Opus 5.5, Sonnet 5.5 and Haiku 5.5, Haiku 5.5 is the only model that accepts it. It also depends on the effort level: the request must use `high` effort or a lower level such as `medium` or `low`. Disabling thinking trades accuracy for speed, so it belongs only where speed is the priority.